During sprint planning for a capture-the-flag training platform, someone estimates the upgrade from Claude Mythos 5 at five minutes, since it looks like a one-line edit in Python:

```python
model = "claude-mythos-5"  # Before
model = "claude-mythos-5-2"  # After
```

One task has to come before that edit: confirming that the organization has access to Claude Mythos 5.2. The model is the counterpart to Claude Fable 5.2 and has the same capabilities, but it is limited to organizations verified through Anthropic's verification programs. The Cyber Verification Program is one such program. The team therefore splits the ticket in two. The first part is to confirm access to Claude Mythos 5.2, and the second part, blocked on the first, is to replace the model ID.